**Questions and answers about using Buffer with Claude**

*Who is Buffer meant for?*
According to its Claude Marketplace listing, the social media tool is built for small businesses, creators and marketing teams. The stated goals of those users are consistent posting and better insight into their content.

*Which networks does it cover?*
The listing names Bluesky, Facebook, Google Business Profile, Instagram, LinkedIn, Mastodon, Pinterest, Substack, Threads, TikTok, X and YouTube.

*Can Claude report on how posts are doing?*
Yes. Once the Buffer plugin is connected, a user can ask Claude about three measures of performance: reactions, comments and reach. The request can span channels and date ranges, or it can go post by post.

*What happens to an idea that is not ready to publish?*
Claude can save it to the user's Ideas board in Buffer. When the user is ready, Claude can turn the saved idea into a post.

*How is content kept organized?*
Buffer offers reusable templates and tags, and the plugin gives Claude five tools for each. Tags are handled through `create_tag`, `update_tag`, `delete_tag`, `get_tag` and `list_tags`. Post templates are handled through `create_post_template`, `update_post_template`, `delete_post_template`, `get_post_template` and `list_post_templates`.